**Closing out issues after the patch lands**

Every Friday, Henrik, an engineering manager at a furniture maker, goes through the list of open vulnerabilities and asks developers which ones they have already patched so he can tick them off.

Claude Security (beta, Enterprise plans) does this tracking itself. When the code that a finding points to changes, Claude re-checks the finding. It marks the finding fixed once that check confirms the fix, so a code change alone doesn't close it. Henrik can drop most of his Friday round and read the statuses instead. The manual option remains: users can always mark findings as fixed themselves in the UI. If a developer tells Henrik an issue is resolved and he wants to record that right away, he can set it to fixed by hand.